**Which fields does `BetaManagedAgentsAgentToolConfigParamsUnion` have? Using Go with Claude Managed Agents.**

It has eight arms, one for each built-in tool in `agent_toolset_20260401`:

| Tool | Arm |
|---|---|
| `bash` | `OfBash` |
| `read` | `OfRead` |
| `write` | `OfWrite` |
| `edit` | `OfEdit` |
| `glob` | `OfGlob` |
| `grep` | `OfGrep` |
| `web_fetch` | `OfWebFetch` |
| `web_search` | `OfWebSearch` |

The union represents one entry of `configs`, the toolset's list of per-tool overrides. Choose the arm for the tool you are overriding and give it a pointer to that tool's own params struct. For `web_fetch`, with the struct's fields elided:

```go
BetaManagedAgentsAgentToolConfigParamsUnion{OfWebFetch: &anthropic.BetaManagedAgentsWebFetchToolConfigParams{...}}
```

Go code written for an SDK in which all tools shared one config type needs to move to this form.